Priya leads a small backend team and wants a fair way to compare the project instruction files her engineers write for Claude, because every review turns into an argument about taste. The claude-md-improver skill, part of the CLAUDE.md Management plugin in the `anthropics/claude-plugins-official` repository, offers a fixed yardstick. Its reference file `quality-criteria.md` scores a CLAUDE.md file on six criteria that add up to 100 points:

- Commands/Workflows: 20
- Architecture Clarity: 20
- Non-Obvious Patterns: 15
- Conciseness: 15
- Currency: 15
- Actionability: 15

Commands and architecture carry the most weight, while the other four count equally. Priya can start the skill by asking "audit my CLAUDE.md files", and the plugin lives at `plugins/claude-md-management`.